**Our identity provider app is registered and the server is up. Where in Claude Desktop do I type the bootstrap PKCE settings?**

Install Claude Desktop on an admin workstation, open the configuration window, and find the **Bootstrap config URL** card in the **Source** section. It points the app at your bootstrap server, the endpoint that returns each user's configuration. Fill in these fields, shown here with Microsoft Entra ID values:

- Bootstrap config URL: `https://YOUR_BOOTSTRAP_HOST/user/bootstrap`
- Client ID: `YOUR_CLIENT_ID`
- Issuer URL: `https://login.microsoftonline.com/YOUR_TENANT_ID/v2.0`
- Scopes: `openid offline_access YOUR_CLIENT_ID/.default`
- Redirect port: empty for Entra, set for Okta

The last four fields sit under Bootstrap OIDC parameters.